Retrieval augmented generation (RAG) combines information retrieval with language model generation. At runtime, when a query is sent, relevant information is first retrieved from an external knowledge base or set of documents based on the input prompt. That information then goes into the context window, the text the model can reference, together with the original query. The model uses it to guide its output. RAG is a general technique, not specific to Claude.